The thread list at `GET /v1/sessions/{session_id}/threads` answers a specific troubleshooting question in Claude Managed Agents (beta): which thread ran the turn? It matters for event deltas, the live previews of response text, because a connection previews only the thread it is reading. An opted-in connection shows no previews when the turn never touched its thread. The Python SDK lists the threads like this:

```python
for thread in client.beta.sessions.threads.list(session.id):
    print(thread.id, thread.parent_thread_id)
```

The primary thread has a null `parent_thread_id`.